Tracy AI Interviewer, Qode's AI interviewer, "does not score, rank or reject people, and never makes a decision about a participant," according to its Claude marketplace listing. The listing states that a person decides. It also instructs hosts, the people who set up the interviews, to review every result themselves before acting on it.